Orienteering courses come out unfinished whenever the network hiccups. The map-making app's agent measures distances through a local function, and after a brief disconnect that function is never called again.

The app uses the Python session tool runner for Claude Managed Agents, which executes allowed custom tool calls alongside the developer's own event loop, `follow_session`:

```python
async with asyncio.TaskGroup() as group:  # Python 3.11+
    running = group.create_task(runner.until_done())
    await follow_session(client)
    running.cancel()
```

`runner.until_done()` runs as a concurrent task, and `running.cancel()` stops it as soon as `follow_session` returns. A stream can fail or end with no error mid-turn, so a `follow_session` that returns after one pass takes the runner down with it. The function must reconnect until the turn is over: until it reads `session.status_terminated`, or `session.status_idle` with a `stop_reason.type` other than `"requires_action"`.